Chen has about forty menu and poster designs for his restaurant on the old design site and has been saving them to his laptop one by one.

Standalone Claude Design has a bulk option for this. On its home page, Chen clicks "Download," then "Download everything," and gets every project he owns. The download includes his files but not his chats or comments, so he saves anything he needs from those separately before the standalone version closes on December 14, 2026.

People in an organization with the HIPAA-ready configuration download projects one at a time instead. They open each project, click "Share" (or "Export" if it has already moved to Claude), choose "Project HTML" (under "More formats" for a slide deck), keep "Project archive" selected, and click "Export."